Priya leads customer support for a meal-kit company. Several times a day, her agents post questions in the team channel such as "is this customer still on the monthly plan?" Then they wait for the one finance colleague who works in Stripe to look it up.

Claude Tag can take these questions once an admin connects Stripe to it. With the Stripe connector added, Claude can answer billing and subscription questions in any channel where that connector is on. The condition matters: the support channel has to be one of those channels.

An admin adds the connector under **Organization settings > Claude Tag > Claude's connectors** and pairs it with the Stripe plugin from Anthropic's plugin marketplace, so Claude knows how to call the API. After that, Priya's agents can bring their subscription questions to `@Claude` in the channel.